**I wanted the Anthropic-hosted identity for an MCP connector, so I gave it only `authorizationServer` and left out `clientId`. Now the connector is gone from Claude Desktop on 3P. Why?**

Most likely the `oauth` object lacks `"mode": "hosted"`. The app doesn't infer that mode. Without it, the object in your `managedMcpServers` entry is read as Bring your own client, which needs `clientId` beside `authorizationServer`. Since `clientId` is missing, the app drops the entry.

Always write the mode explicitly:

```json
"oauth": {
  "mode": "hosted",
  "authorizationServer": ["https://auth.example.com"]
}
```

In the in-app configuration window, the same choice is labeled **Anthropic-hosted client identity (requires Claude.ai sign-in)**.